Ten minutes became the default gap between managed-configuration checks for a running Claude Desktop app in third-party (3P) deployments on 2026-09-04, down from the earlier 30. The same release, v1.46388.1, let administrators choose any interval between 2 and 30 minutes. They could deliver the value through served configuration, where it took effect with no restart, or through device management. The key that holds this interval is `configRecheckIntervalMinutes`.